`client.beta.organization.claude_tag.bundles.credentials.create` in the Python SDK takes the Bundle's `capp_` ID as its first positional argument and adds a credential to that Claude Tag Bundle. The returned object's `id` is an `apc_` value that later requests require. The method is part of the Claude Tag API, a beta for Claude Enterprise organizations only.

```python
import os
import anthropic

client = anthropic.Anthropic()
secret = os.environ["BILLING_API_KEY"]

credential = client.beta.organization.claude_tag.bundles.credentials.create(
    "capp_011CZkZjLP1cWxj5EtMmdgbq",
    display_name="Billing API",
    allowed_hosts=["billing.example.com"],
    auth={
        "type": "bearer",
        "headers": [{"name": "Authorization", "value": f"Bearer {secret}"}],
    },
)

print(credential.id)
```